A developer at a furniture-visualization startup needs to point a client's account at the client's own storage bucket and encryption key. She isn't sure which credential to use, and a teammate's earlier attempt came back as 404.

The calls belong to the data controls API (beta), which sets an end customer's key and bucket on their user profile under Enterprise Frontier Safeguards (EFS, in beta) on Claude Models on Google Cloud (Google managed). Updating these settings takes an access token, and the token must belong to a user or a service account that has the admin role in the startup's Anthropic organization. Either kind of identity works as long as it holds that role. If the calls return a 404 error, the next step is to ask the startup's Anthropic account team, which also provides the full steps for customer-held keys and buckets.